**Q: Just checking that I've read this properly: in the claude-code-playground code of conduct, the Permanent Ban level is described in terms of a pattern of violations?**

Yes. Permanent Ban is level 4, the last of the four enforcement levels in the Code of Conduct of anthropics/claude-code-playground. It applies to someone demonstrating a pattern of violation of community standards. The document says this includes sustained inappropriate behavior, harassment of an individual, or aggression toward or disparagement of classes of individuals. The consequence, in its words, is "A permanent ban from any sort of public interaction within the community."